**Questions and answers about the bar-prep-questions skill**

These answers concern bar-prep-questions, a skill in the law-student plugin of Anthropic's claude-for-legal GitHub repository that has Claude generate bar exam practice.

*Does "MBE" apply to every student?*
It does not. As the skill explains it, the MBE (Multistate Bar Examination) is the multiple-choice portion of the traditional UBE. The NextGen Bar Exam replaces it with its own integrated sets of multiple-choice and short-answer questions.

*Why does the skill care so much about confidence?*
No question can be generated without stating a rule. The skill's position is that "A wrong rule stated confidently is worse than no question."

*What does a VERIFY tag in an explanation mean?*
It marks a rule on which Claude is not confident. In every MBE answer explanation, if the rule that makes the correct answer correct falls in that category, Claude is told to add `[VERIFY: rule — confirm against your prep course outline]`. The skill says to use the tag liberally.

*Does it follow my study plan?*
It does if you have one. The separate `study-plan` skill writes `~/.claude/plugins/config/claude-for-legal/law-student/study-plan.yaml`, and bar-prep-questions loads that file when it exists. Any session scheduled there for today, and any weak subjects it says to weight, are honored.

*What do I see when a session ends?*
The report lists your score, what you missed, the 2-3 subtopics where misses clustered, and the subtopics you handled well. It also compares the result with prior sessions on the subject and gives a study plan update with the date of the next scheduled session. In the template's example, hearsay exceptions missed in 3 of the last 4 sessions count as stuck, and the student is routed to `/law-student:socratic-drill`, the plugin's Socratic drilling skill.